**Underscores in `inference.headers` names: passed through literally or not? Self-hosted Claude Managed Agents 0.20.0.**

Not literally. In 0.20.0, the server reads every underscore in an `inference.headers` name, the setting that holds your custom headers, as a hyphen. Release 0.18.0 treats these names differently, so review them when you upgrade.

The conversion matters because a 0.20.0 server doesn't start when a custom header has a reserved name. Take `x_api_key`: the server reads it as `x-api-key`, which is reserved, so that entry has to be deleted from the new release's settings. A repeated name blocks startup in the same way, so also check that no two of your names become identical once `_` is read as `-`.